**Converting frames to YUV420 for the Zoom Meeting SDK on Windows**

The Zoom plugin in the anthropics/knowledge-work-plugins GitHub repository includes a guide titled "Send Raw Data (Virtual Camera & Microphone)". It explains how a Windows application built on the Zoom Meeting SDK can push its own video into a meeting as a virtual camera. One of the guide's key patterns concerns pixel format. Its examples handle frames with OpenCV in BGR form (blue, green and red channels) and convert each frame to YUV420, also labeled I420, before sending it.

With OpenCV the conversion takes two lines:

```cpp
cv::Mat yuv;
cv::cvtColor(bgrFrame, yuv, cv::COLOR_BGR2YUV_I420);
```

Here `bgrFrame` is the input image, and `yuv` receives the converted result. The constant `cv::COLOR_BGR2YUV_I420` names both the starting format and the target format.

For manual conversion, the guide writes out how the Y, U and V components are computed from a pixel's red (R), green (G) and blue (B) values:

```cpp
// Y = 0.299*R + 0.587*G + 0.114*B
// U = -0.169*R - 0.331*G + 0.500*B + 128
// V = 0.500*R - 0.419*G - 0.081*B + 128
```

Green has the largest weight in Y, at 0.587. The U and V formulas each add an offset of 128, and Y has no offset.

Skipping the conversion produces a recognizable symptom. In its table of common issues, the guide attributes wrong colors in the sent video to supplying BGR instead of YUV, and the remedy it lists is to convert to YUV420.